**I've done blended acquisition math for years. Am I right that the Attribution PPC & Organic - Automations.app plugin matches spend to outcomes on currency and time window?**

That's right. The skill `attribution-channel-economics` calculates total deduplicated paid spend, and it does so in the same currency and the same window as verified first-party outcomes. Deduplicated means that spend is not counted twice in the total. The Claude marketplace listing for Attribution PPC & Organic - Automations.app says to use this skill when blended acquisition economics is the primary task. It belongs to the plugin's set of 16 read-only skills for paid and organic acquisition and attribution.